An engineering manager at a logistics company wants his four developers to learn how to use Claude on Amazon Bedrock. He has started drafting his own test questions to check that the material sticks, and he would like some marker that each person finished.

Claude Academy's course Claude with Amazon Bedrock already includes both. It has 8 quizzes. Seven of them each close a section: working with the API, prompt evaluations, prompt engineering, tool use, Retrieval Augmented Generation, features of Claude and Model Context Protocol. The Agents section has no quiz of its own. The eighth quiz is the final assessment, which comes after Agents, and the course ends with a completion badge. The manager can ask his developers to take each quiz as they reach it and work through to the badge.